**I figured the Claude desktop app cleans up filenames before a Hardware Buddy folder push, so I can write straight to `file.path`. True?**

Don't rely on that. The desktop sends whatever filenames are in the dropped folder, so a device that accepts folder push should validate `file.path` before writing. That value is the `path` field of the command that announces each file:

```json
{"cmd":"file","path":"manifest.json","size":412}
```

REFERENCE.md in anthropics/claude-desktop-buddy says to reject `..` and absolute paths. It allows one exception: a device whose filesystem holds nothing you would mind having overwritten. If the device stores anything you want to keep, do the check before the first write.